Telling callers what happened is part of the job when your middleware gets them past a failed Claude API request. Consider a conversation on a Claude model with preserved thinking in which something earlier was changed, so the thinking after it is invalid. Your gateway works around the failure and returns a response, yet the change remains in the conversation history the caller holds. That leftover change is why a library, proxy or gateway should report any recovery from a prefix-check failure.